A job board has 200,000 archived listings with no category labels. In October 2024, its developer ran a loop that sent one listing to Claude, waited for the answer, then sent the next. Nobody needed the labels that minute, but the budget for the cleanup was tight.

The Message Batches API fit this job. It became available in beta on October 8, 2024, for processing large batches of queries asynchronously in the Claude API at 50 percent less cost. Asynchronous means the application hands over the work without waiting on each individual reply, which suits a backlog where no job seeker is watching a loading screen. The developer would group the listing queries into batches instead of looping over single calls. The beta ended on December 17, 2024, when the Message Batches API became available without a beta header.